Files with the `.php` extension can receive language server support in Claude Code, meaning code intelligence and diagnostics supplied by Intelephense, a language server for PHP. Among the plugins in Anthropic's `claude-plugins-official` repository on GitHub, one that names `.php` under its supported extensions is php-lsp, and `.php` is the only extension in its list.